A medical-billing company wants Claude to click through insurer websites and fill in claim forms. Its Claude API organization has HIPAA readiness enabled, and a trial request with made-up patient data went through without an error. The developer takes this as permission to use real claims.

It is not permission. The browser use tool (`/v1/messages` with the `browser` toolset) is not covered under HIPAA readiness, yet requests that include it are not blocked. A feature that is not HIPAA eligible stays outside HIPAA readiness even when the request succeeds, so protected health information (PHI) must not be sent through it.

Some non-eligible features fail visibly instead. A HIPAA-enabled organization that sends the `thinking-display-titles-2026-12-01` beta header for thinking titles receives a `400` error. Check a feature's HIPAA eligibility before sending PHI, whatever the response code.